"Is the bucket ARN wrong?" asks an engineer at a podcast-transcription service. She has just linked a broadcaster's Amazon Bedrock project to its user profile, the record that identifies this end customer to Anthropic. Her next command, which saves the bucket and key on the project, came back with a `ConflictException`, and she is about to rebuild the bucket.

Nothing needs rebuilding. During onboarding to Enterprise Frontier Safeguards (EFS), the feature that keeps retained prompts and responses in customer-controlled storage, a `ConflictException` from `aws bedrock put-project-data-retention-storage` means that Anthropic's approval hasn't reached AWS yet. The fix is to wait a few minutes and run the same command again. Once the storage is saved, she can move on to enrolling the broadcaster's project in EFS.